A team lead sees that a third-party app a colleague approved last month can no longer get new tokens, and she wants to know whether its access was withdrawn.

The Claude API's compliance activity feed can help. When an OAuth connection, meaning the consent given to an OAuth app, is revoked, the feed may hold a `platform_oauth_connection_revoked` activity. From then on the app cannot get new tokens through that connection.

```
GET /v1/compliance/activities?activity_types[]=platform_oauth_connection_revoked
```

Each record carries `oauth_client_id`, `oauth_connection_id` (the tagged ID of the revoked connection) and an optional `reason`.

An empty result does not prove that the connection is still active, because some revocations are never recorded. If the app, or the organization that registered the app, revoked the connection, any record of it exists only in that organization.